**Three Meta-related skills in the PaidSync plugin, compared**

PaidSync, a Claude marketplace plugin that connects Claude to a user's own ad accounts, has three skills that draw on Meta. A skill here is a part of the plugin meant for one kind of request. The three differ in whose ads they examine and how widely they look.

| Skill | Use it for | What it reads or checks |
|---|---|---|
| `meta-ads-audit` | A Meta or Facebook Ads audit, a health check, or taking over a Meta account | Checks that include account status, the pixel against reported results, attribution windows, structure, delivery and placements |
| `creative-fatigue-scan` | Which Meta ads are tired, creative fatigue, why Meta results slide as frequency climbs, or what creative to brief next | Meta's own fatigue flag and rankings, read first |
| `competitor-ads-scan` | What competitors are running, competitor ads, Ad Library research or new ad angles | Named competitors' ads in Meta's Ad Library, grouped by theme |

The audit skill works at the level of the account. Its checks run from the account's status through measurement, such as the pixel and attribution windows, to how ads are structured and delivered.

With `creative-fatigue-scan` the focus narrows to the ads themselves and whether they have become tired. Its starting evidence comes from Meta, because the platform's fatigue flag and rankings are read before anything else.

Other advertisers are the subject of `competitor-ads-scan`. It works from competitors who are named, reading their ads in Meta's Ad Library and grouping the themes.

Two of the skills bear on planning new ads. A question about what creative to brief next goes to `creative-fatigue-scan`, and a request for new ad angles goes to `competitor-ads-scan`.